Secure coding guidelines used to be hard to enforce and seldom standardized, according to Anthropic Deputy CISO Jason Clinton's July 21, 2026 article. Anthropic's answer is to have the guidelines applied as code is generated and to close the loop, updating the relevant file whenever an agent finds a class of bug so that it does not come back. Clinton acknowledges the resulting code is still not always perfect. The guidelines live in CLAUDE.md files and in references to org-wide skills.